Marisol manages a small translation agency, and every Monday she pastes the contents of a dozen spreadsheets into a chat window and then copies the cleaned-up results back by hand. Her company has deployed Claude Desktop on third-party (3P), which makes the copying unnecessary. Like standard Claude Desktop, it works directly with files on the user's computer.

Marisol attaches the folder that holds the spreadsheets to her session as a workspace folder. A session can have one or more workspace folders, so she can attach her glossary folder as well. The agent can then read the files inside those folders, modify them, and create new ones next to them. When a job calls for a script, such as merging the spreadsheets, the agent runs code against the files inside the sandbox VM.